The treasurer of a sports club wants a say before the club's agent emails two hundred members about unpaid dues. So far the developer has relied on a prompt line asking the agent to check first, then typed "yes" into the chat.

Claude Managed Agents, currently in beta, has a dedicated event for this decision. When a permission policy requires confirmation for a call, the app sends `user.tool_confirmation` to approve or deny it. The event covers all three kinds of call: agent tools, MCP tools and custom tools. The treasurer's Approve and Deny buttons can each send one.

To see how a call was evaluated, the app reads `agent.tool_use` and `agent.mcp_tool_use` events. Both carry `evaluated_permission`, and they usually carry `evaluation` too, so the code should tolerate that second field being absent.